**Q: I ran `mcp dev mcp_server.py`, the terminal printed some text, and no browser window appeared. Where is the inspector?**

Look in that terminal output for a local URL that begins with `http://127.0.0.1:6274`. The command starts the MCP Inspector, the browser-based server tester included in the Python MCP SDK, and prints the address where you can reach it.

If the inspector doesn't open by itself, copy the URL into your browser. Take the full URL exactly as printed, including whatever follows the port number, since `http://127.0.0.1:6274` is only how it starts. After the page loads in version 2 of the inspector, turn on the switch on your server's card to connect.